**Q: I work on a different Terraform provider. Are tfcompat's test cases locked to Anthropic's repo, or can I run them on mine?**

You can run them on yours, provided it is a plugin-framework provider. `tfcompat` is the breaking-change tool in `tools/tfcompat` of anthropics/terraform-provider-anthropic, and its test cases are rows that pair one change with the findings it must produce. `tfcompattest` can run the same cases against any plugin-framework provider from that provider's own Go tests. To set it up, add a `require` and a `replace` for the module, then follow the example in `tfcompattest/kit.go`.